A developer writing internal documentation has been asked to record exactly which operations become available when her company links Claude to Intercom. A general description will not do, because her page needs the precise names.

The Intercom MCP Server, listed in the Claude marketplace as the Intercom connector, provides six tools. The listing gives them as follows:

```
search
fetch
search_conversations
get_conversation
search_contacts
get_contact
```

The names fall into three pairs. Two refer to conversations (search_conversations and get_conversation), two refer to contacts (search_contacts and get_contact), and the remaining two are simply search and fetch. She should note the spelling when copying them: the search_ tools use the plural noun and the get_ tools use the singular. The listing describes the server as giving AI tools access to Intercom conversations, tickets and user data.